**What permission does an app need to configure the apps on a Zoom Room controller?**

It needs the granular OAuth scope `zoom_rooms:write:zoom_apps:admin`. The endpoint is called Config Zoom Room Controller Apps, and it is the one entry in the Room Apps group under Zoom Rooms in the granular-scopes reference of the Zoom plugin, found in Anthropic's knowledge-work-plugins repository. Read left to right, the scope names the product (`zoom_rooms`), the action (`write`), the resource (`zoom_apps`) and the `:admin` suffix. The reference gives no plain or `:master` alternative for this endpoint.